**The official tier of Claude Code marketplaces**

The official tier of Claude Code plugin marketplaces (the catalogs plugins are installed from) is made up of these names:

* `claude-plugins-official`
* `claude-code-marketplace`
* `claude-code-plugins`
* `anthropic-marketplace`
* `anthropic-plugins`
* `agent-skills`
* `anthropic-agent-skills`
* `life-sciences`
* `knowledge-work-plugins`
* `claude-for-legal`
* `claude-for-financial-services`
* `financial-services-plugins`
* `first-party-plugins`
* `claude-tag-plugins`

Claude Code accepts them for marketplaces sourced from `github.com/anthropics/` repositories.